**Stopping sleep from pausing local Claude Code project threads**

A thread that a Claude Code project runs on your machine works only while the machine is awake with Remote Control on, so automatic sleep interrupts it. The Claude desktop app can prevent the computer from going to sleep by itself. Open **Settings > Code** or **Settings > Claude Code** and choose the value **While Remote Control is on** in the **Keep computer awake for Claude Code** dropdown. Projects are a public beta feature.